The scoring step of binder-gauntlet (step 4, in Anthropic's `life-sciences` repository) writes `scores/<batch>.csv`, which has one row per candidate per predictor, and these files are merged into `designs.csv`. It typically takes minutes. On a cluster it can run in the utility pod, as a CPU-only job, or locally once the predictors' confidence files have been copied back.